**When the roadmap-update skill applies**

The roadmap-update skill in Anthropic's Product Management plugin names four situations in its description. The first is adding a new initiative and deciding what moves to make room for it. The second is shifting priorities after new information comes in. The third is moving timelines because a dependency slipped. The fourth is building from scratch a Now/Next/Later view, a roadmap format that sorts work into committed, planned and directional items.